**Could someone paste a curl command for fetching an API key's details from Anthropic's Admin API? I keep second-guessing how the auth header should look.**

Here is a call to the Retrieve API Key endpoint, which returns information about one API key in your organization:

```bash
curl https://api.anthropic.com/v1/organizations/api_keys/$API_KEY_ID \
    -H 'anthropic-version: 2026-10-21' \
    -H "Authorization: Bearer $ANTHROPIC_API_KEY"
```

Set `API_KEY_ID` to the ID of the key you are looking up. `ANTHROPIC_API_KEY` must hold an Admin API key, since the endpoint requires one, and it is sent as a Bearer token in the `Authorization` header. The `anthropic-version` header, set here to `2026-10-21`, is optional for this endpoint. Expect details about the key in the response, never its secret value.